**If Claude has both a browser and a desktop available, how does the SDK know which of my drivers a given call is meant for?**

Every call is labeled. It carries a `toolset_name` whose value is `browser` or `computer`, and the tool runner, the SDK helper that runs the agentic loop, delivers the call to the matching instance.

The setup in the Python and TypeScript SDKs, where both toolsets are in beta, is to put a browser toolset instance and a computer toolset instance in the same `tools` list: `tools=[browser, desktop]` in Python or `tools: [browser, desktop]` in TypeScript. A single request can then handle work that spans both, such as "Copy the heading on example.com into the open text editor."